Nothing is broken in the nightly job at a solar-installer scheduling company, yet its owner has spotted a deprecation notice next to the endpoint it calls, `/v1/organizations/tunnels`. She wants to know how urgent this is and what to edit.

That path is the previous Admin API surface for MCP tunnels on Claude Platform (research preview). It continues to work during a migration window, which explains why the job still runs. Its replacement is the Tunnels REST API, and migrating takes three changes:

| Item | Previous | Current |
| --- | --- | --- |
| Path | `/v1/organizations/tunnels` | `/v1/tunnels` |
| `anthropic-beta` header | `mcp-tunnels-2026-05-19` | `mcp-tunnels-2026-06-22` |
| Token scope | `org:manage_tunnels` | `workspace:manage_tunnels` |

The scope is that of the Workload Identity Federation (WIF) token, so editing the path and header in the script covers only two of the three changes.